**Q: I run a shop outside the US. Will Anthropic's Small Business plugin just assume dollars and American taxes?**

No. The Small Business plugin, in Anthropic's knowledge-work-plugins GitHub repository, has a plugin-wide rule on currency, country and financial year, kept in `small-business/shared/currency-and-locale.md`. It covers every skill that emits an amount, a date in prose, or a period such as "this quarter" or "year to date." The rule treats the plugin as global: nothing it emits should assume US dollars, a business that runs on the calendar year, or US tax law. The one exception is when the business context, the stored description of your company, says the business is in the US.